An upgrade checklist for Claude Managed Agents (beta) needs an extra line when the target model is Claude Mythos 5.2 or Claude Fable 5.2 and the agent has an advisor, a model it consults mid-turn. An existing choice such as `claude-opus-5-6` no longer forms a valid pair with the agent, and invalid pairs are rejected with a 400 at save time. The fix is to point the `advisor` member of `multiagent` at one of the two accepted models, `claude-mythos-5-2` or `claude-fable-5-2`:

```json
"advisor": {"type": "enabled", "model": "claude-mythos-5-2"}
```